Dmitri runs a small game server community. Players report crashes in Discord, and his monitoring script fires a webhook whenever the server falls over. All evening he copies these messages by hand and pastes them into his Claude Code session so that Claude Code can look at the code involved.

The Claude Code feature that fits is Channels. It pushes events from Telegram, Discord, iMessage, or your own webhooks into a Claude Code session. Both of Dmitri's inputs are on that list: the Discord reports come from a supported chat app, and the monitoring alert is one of his own webhooks. With Channels, those events get pushed into the session and the copying step goes away. If his reports came through Slack and he wanted pull requests back, the better fit would be Claude Tag, which is available on Team and Enterprise plans.